**Reusing an existing MCP server object with the Python Agent SDK**

A developer who already has an `mcp.server.Server` object can use it in-process with the Python Agent SDK without going through `create_sdk_mcp_server()`, the usual way to create an in-process server configuration. The server object goes into a dict under the key `instance`, next to a `name` string and `type` set to `"sdk"`. With every one of those three keys filled in, the dict matches `McpSdkServerConfig`.

```python
def as_sdk_config(server, name):
    # server: an mcp.server.Server object
    return {"type": "sdk", "name": name, "instance": server}
```